**Ending the code while keeping the volume**

An administrator who wants a session's code stopped but its `/workspace` volume kept should target the pod alone on a Kubernetes deployment of self-hosted Claude Managed Agents. The volume's fate is tied to the `sandbox` object on GKE, and to both `sandboxclaim` and `sandbox` elsewhere, so those objects must survive. One case offers less safety. A `Terminating` pod of the session also needs stopping, and `/workspace` can vanish along with it, which makes copying the session's files a decision to take in advance.